**The life of an MCP tunnel deployment, seen from the network**

An MCP tunnel in Claude Enterprise runs as a set of components called the tunnel stack, and different components use the network at different stages. Two things hold at every stage: the stack depends on DNS, and it requires no inbound firewall rules.

*Before an install or upgrade.* The cosign tool performs verification. It reaches `us-docker.pkg.dev` and `tuf-repo-cdn.sigstore.dev` over TCP port 443.

*During an install or upgrade.* Helm, the cluster nodes, and Docker need TCP 443 to `us-docker.pkg.dev`. A team that runs its own registry mirror can use that as the destination instead.

*When setup runs.* The setup component, named `setup`, calls `api.anthropic.com` on TCP 443. The need is not limited to the first day. Every run that uses a setup token makes this connection, and a later replacement of the certificate authority (CA) is such a run. A firewall rule that was removed after installation would be missing at that point.

*While the tunnel serves calls.* Two components are active at runtime. The tunnel client, `tunnel-client`, holds long-lived connections on TCP 443 to `elm.relay.anthropic.com` and `maple.relay.anthropic.com`. It connects over WebSocket, and all calls share the connection. The stack's proxy, `mcp-proxy`, connects to the organization's own MCP servers. It has no fixed port, because the ports and protocols are whatever the deployment's routes specify.